Two kinds of Claude Desktop device disregard the Enterprise Admin Console's **Block other accounts after a member signs in** switch and its **Allowed organizations** list. The first has a managed profile that restricts the deployment mode; the switch and the list simply don't apply there. The second has an organization restriction deployed by device management, whose value takes over from both controls. That restriction is the `forceLoginOrgUUID` key, and administrators should add it to any profile of the first kind to limit sign-in.